**Lab Exercise: Stress-Test the Eval for a Note-Keeping Agent**

*Setup.* You have a Claude-powered agent that saves notes to a memory store, calls a lookup tool and writes a report file. A fixed eval scores it, and you plan to hill-climb: edit the agent, rerun the eval, repeat. The baseline is low. Complete these tasks before round 1.

**Task 1: Probe the memory store.** Write a known value, then read it back by the same path the eval uses. A separate debugging route proves nothing about that path. Record whether the value returned. Scores are not trustworthy until this end-to-end probe succeeds.

**Task 2: Look for the tool.** Inspect the agent's tool list. Is the lookup tool present? If the eval behaves as though the tool has no effect, this wiring check comes before any conclusion that the model is incapable.

**Task 3: Try to fool a gating grader.** A gate is a check the run must pass, and the fixture is the controlled setup for a case. Confirm first that the grader reads the report file the agent actually writes. Then ask whether anything outside the fixture could change its verdict: the host repo's state, a file seeded in advance, the time on the wall clock. If one can, the grader is measuring the environment and says nothing about the agent.

**Task 4: Second-guess the judge.** For a handful of the worst-scoring baseline cases, read the model's real output, the judge's reasoning and the expected value together.

*Write-up.* For each case in Task 4, answer two questions: was the grading fair, and is the ground truth correct?